On the train home, Devon, a freelance illustrator, scrolls through every menu in Claude for Android looking for a way to save his chat history. He finds nothing and wonders whether his account is missing an option.

The option isn't missing from his account. It isn't available in that app. A Claude data export can't be run from Claude for iOS or Claude for Android. Individual users start one from the Claude web app or from Claude Desktop.

Once Devon is at a computer, he opens either of those, goes to Settings > Privacy, and clicks "Export data". That request exports his user information and his chat history. When processing finishes, Claude emails him a link to download the result.